**How Anthropic support finds an organization's Claude Desktop telemetry**

For Anthropic support to locate the events from one third-party (3P) deployment of Claude Desktop, the telemetry is tagged with an organization identifier. That same identifier determines where users' local data is stored, but it plays no part in authentication. The administrator generates a UUID for it, unless the Admin Console is in use, which fills it in automatically. The value goes in the string key `deploymentOrganizationUuid`, named "Organization UUID" in the app and supported from version 1.2581.0.